Yusuf is writing his first test for a Claude Code mod, a plugin whose behaviour lives in a hooks module. It fails with an error naming `process.run`, an event he never called directly.

A mod test gets the engine's own `$` and a plugin's `on`. Each call on `$` is one the engine makes, through every hook of the mod loaded as it ships. The hooks the test registers with `on` sit beneath the mod, where the rest of the world would be, and nothing is beneath them, so a call they leave unanswered throws, naming its event. `ui.render` does answer, with the node Claude Code draws. With the kit imported, Yusuf answers the call inside his test:

```ts
import { describe, expect, mock, test, tier } from 'claude-code/testing'
```

```ts
on('process.run', () => ({
  value: {
    exitCode: 128,
    stdout: '',
    stderr: 'fatal: not a git repository',
    isStdoutTruncated: false,
    isStderrTruncated: false,
  },
}))
```